**Prompt engineering techniques (course module)**

"Prompt engineering techniques" is the third module in "Building with the Claude API", a course on Claude Academy. It begins with a lesson called Prompt engineering and then gives one lesson to each of four techniques: Being clear and direct, Being specific, Structure with XML tags, and Providing examples. A "Quiz on prompt engineering techniques" ends the module.